Four engineers building an inventory app for independent bookstores want shared access to Claude for the whole group, but they have never paid for a team subscription and cash is tight.

Anthropic's Claude Startups program, for founders building companies on Claude, covers this case. Its October 6, 2026 expansion lists a free year of Claude Team with up to five Premium seats. The offer carries one condition: it is for companies that are new to Team. The bookstore team meets it, and four seats fall within the limit of five. A startup already on Claude Team would fall outside this particular benefit. As of an October 13, 2026 update, the current cohort was full and Anthropic was not accepting new applications.